# Design note: trust between administrators and developers in console-managed Claude Code

When Claude Code in the terminal is managed from the Enterprise Admin Console, administrators and developers each have powers that the design has to account for.

## What console editors can do

Several settings can run a command on a developer's computer, in some cases without asking the developer:

- On the **Connection** page: **AWS profile name**, **AWS config directory**, **GCP credentials file path** and **Helper script**
- On the **Telemetry & updates** page: **OTLP headers helper script**
- In the organization's JSON: `hooks` and `statusLine`

For that reason, the Owner role belongs only with people trusted to run programs on developers' computers. The same standard covers any other access to the **Desktop 3P** pages, the **Claude Code** page, or groups' policies.

## What developers can do

Bypassing the console settings requires no administrator access. Certain bypasses have a limiting key, either in the computer's managed settings or in the console JSON, and the rest are limited only by controls outside Claude Code.

Mods have a key. A developer can install a plugin that contains a mod, load one with `--plugin-dir`, or ask Claude to write one. The mod executes code as the developer, and its own actions fall outside the deny rules, **Disabled built-in tools** and **Built-in tool policy**. Setting `allowManagedHooksOnly` to `true` in the JSON limits this. It also disables developers' own hooks and any hooks and mods in plugins that they add, even plugins from the organization's **Plugin marketplaces**.

OpenTelemetry export is under the developer's influence too. They can stop it on their computer, for example with a very short export timeout, and they can change the identity that it reports.